# Closing the browser even when the run fails

A tutoring marketplace has a scheduled script in which Claude checks tutors' public calendars in a browser. The close call sits on the script's last line, so an exception earlier on skips it.

A driver for the browser toolset class, in beta in the Python and TypeScript SDKs, can be scoped around the whole run instead. Below, `MyBrowser` is your subclass of `BetaAbstractBrowserToolset20260801`, `backend` is your automation wrapper, and the URL policy is the function that checks `navigate` addresses.

In Python, Anthropic's example uses the driver as a context manager:

```python
with MyBrowser(backend, url_policy=url_policy) as browser:
    ...  # create the tool runner with tools=[browser] and iterate it here
```

The TypeScript example closes it explicitly in a `finally` block:

```typescript
const browser = new MyBrowser(backend, { urlPolicy });
try {
  // create the tool runner with tools: [browser] and iterate it here
} finally {
  await browser.close();
}
```